**Testing a Claude Enterprise MCP tunnel. Which results in the proxy log can I ignore, and which mean digging?**

Look at the `request completed` lines in the `mcp-proxy` log and find the one whose `request_host` is the connector's hostname. Its `status` field is your MCP server's response.

A `401` logged before the member signs in to the connector is normal and needs no action. A `200` or `202` at the time of the test tool call means the tunnel works.

Two outcomes call for investigation: no line at all for the call, or another status for that call. In either case, find where the request failed by checking, in order, the tunnel client's connection to Anthropic, the TLS handshake between Anthropic and the proxy, and the proxy's routing to your server.